A brand director is skeptical of AI shopping tools because she fears they would suggest combinations that clash with her label's look. J.Crew addressed this in Style Advisor, the AI stylist it launched on JCrew.com on November 12, 2026. Every recommendation starts from looks that J.Crew stylists created for the brand's catalog shoots. Style Advisor shows those looks in photos, so the customer sees the full outfit. According to Anthropic's article on the launch, because every look comes from J.Crew's stylists, the recommendations stay consistent with J.Crew's styling point of view. The director's concern is met at the level of source material: the starting point is always a look the brand's own stylists made.